Priya runs engineering operations at a logistics firm and wants a daily count of what her developers ask Claude Code, along with how long those requests are. She currently collects the numbers through a weekly survey.

Claude Code's OpenTelemetry export can replace the survey. With telemetry on and a logs exporter configured, Claude Code logs a `claude_code.user_prompt` event each time a prompt is submitted:

```bash
export CLAUDE_CODE_ENABLE_TELEMETRY=1
export OTEL_LOGS_EXPORTER=otlp
```

Each event has `event.name` set to `"user_prompt"` and carries the standard attributes, an ISO 8601 `event.timestamp`, the `event.sequence` counter (counted per Claude Code process), and `prompt_length`, the length of the prompt. Priya should read her totals with one caveat: the event is also logged on turns that Claude Code starts on its own, so not every event comes from a person typing.